# Following a report through a session on self-hosted Claude Managed Agents

Suppose an analyst has a quarterly report and wants an agent to read it, rework its tables and return a cleaned-up file. The job touches all three reasons to use the Files API, which is in preview on self-hosted Claude Managed Agents: giving an agent images or documents to read, letting it work on files in its sandbox and return results, and reusing a file across messages or sessions without another upload.

The report can reach the agent by two routes.

**Through a message.** The client references the uploaded report in a `document` block, or in an `image` block for a picture. The server includes that file in the session's model requests.

**Through the sandbox.** The client attaches the file as a session resource, and the server copies it to `/mnt/session/uploads`. It is read-only there, so the agent can't edit it in place.

For the way back, the agent writes its cleaned-up tables under `/mnt/session/outputs`. The server tells the agent about this directory, and clients can download what the agent writes there.

Whether the sandbox route works depends on the deployment:

- **Docker Compose:** turning on the Files API starts copying as well.
- **Kubernetes:** copying is a second switch that the operator turns on in addition to the Files API.
- **Workers that you start yourself:** these need another way to move data in and out.

Next quarter, a new session can refer to the same report by its ID for comparison, with no second upload.